**Worked example: a rollback that overruns its window**

This hypothetical walk-through applies the fictional card-declines triage reference from Anthropic's anthropics/oncall-kit repository, written for a made-up web shop.

*Recognition.* Suppose the "Payments SLO" dashboard shows declines above baseline, support receives a cluster of "card doesn't work" reports, and checkout conversion dips although traffic is flat. All three listed symptoms are present.

*Scope.* The responder breaks the decline rate down by processor, card network and region. Every slice is up, which roughly implicates the shop itself. A single affected processor would have pointed upstream. The processor's status feed, checked next, shows no degradation.

*Timeline.* The responder compares the onset with the deploy window in #releases. Because risk-rule pushes don't post to that channel in the example, the responder also opens the rules changelog and finds a change in the window.

*Classification.* The shop's own risk rejections have spiked. Together with the rule change, that usually means a rule is over-matching, so the responder proposes a rule rollback and routes to @risk-eng. If the breach is sustained by the standard in ONCALL.md, it takes page severity.

*Overrun.* The expected window for a rule rollback is about 10 minutes. Suppose it passes and declines stay high. The reference reads a blown window as evidence of a wrong classification, so the responder re-runs the first checks with the ruled-out branches restored.

*Second pass.* This time the logs show gateway 5xx errors mixed with the declines, and a checkout deploy falls in the window. That pair usually means the shop's own regression is presenting as declines, and the incident is treated as the deploy-rollout class instead.